A web agency's accessibility auditor has finished reviewing a client's site files and is waiting for input. The team tracks work in Linear and wants this same conversation connected to it, with web access kept off.

In Claude Managed Agents, one `sessions.update()` call on the `idle` session does it. The `mcp_servers` array declares the Linear MCP server, and an `mcp_toolset` entry in `tools` refers to it by name (Python):

```python
client.beta.sessions.update(
    session.id,
    agent={
        "tools": [
            {"type": "agent_toolset_20260401",
             "default_config": {"permission_policy": {"type": "auto"}},
             "configs": [{"name": "web_fetch", "enabled": False},
                         {"name": "web_search", "enabled": False}]},
            {"type": "mcp_toolset", "mcp_server_name": "linear"},
        ],
        "mcp_servers": [{"type": "url", "name": "linear",
                         "url": "https://mcp.linear.app/sse"}],
    },
)
```

Both arrays fully replace the session's existing ones, so other tools or servers worth keeping must be included. The change is local to this session. Vaults, which sessions reference for MCP credentials, can be attached only at session creation.